**When my client asks an MCP server for its tools, what does each entry look like? I'd love to see a concrete one before I write the parser.**

The Model Context Protocol (MCP) method for this is `tools/list`, which returns an array of tool definitions. The example flight-search definition has five fields: `name`, `title`, `description`, `inputSchema`, and `outputSchema`. Both schemas are JSON Schema, one for the arguments and one for the structured result.

```json
{
  "name": "searchFlights",
  "title": "Search Flights",
  "description": "Search for available flights",
  "inputSchema": {
    "type": "object",
    "properties": {
      "origin": { "type": "string", "description": "Departure city" },
      "destination": { "type": "string", "description": "Arrival city" },
      "date": { "type": "string", "format": "date", "description": "Travel date" }
    },
    "required": ["origin", "destination", "date"]
  },
  "outputSchema": {
    "type": "object",
    "properties": {
      "flights": {
        "type": "array",
        "items": {
          "type": "object",
          "properties": {
            "flightNumber": { "type": "string" },
            "priceUsd": { "type": "number" }
          },
          "required": ["flightNumber", "priceUsd"]
        }
      }
    },
    "required": ["flights"]
  }
}
```